Failure-handling and time-limit instructions for a workflow run in Claude Managed Agents (beta) are written in plain language in the prompt. A workflow run is the background execution of a program that runs many agents, available with the `multiagent_20261001` type (not on Amazon Bedrock). Two examples:

```text
One agent failing must not fail the run. If an agent fails to read a contract, list that contract as not covered. When the run ends, tell me which contracts weren't covered.
```

```text
Give the run a one-hour time limit.
```